A bootcamp student named Tomasz opens an empty Python notebook for a weekend project, a support chatbot, and does not know which lines have to come first before he can talk to Claude.

The Claude Cookbook recipe "Creating a customer service agent with client-side tools" (published April 3, 2024) begins with exactly this setup for the Claude API. One line installs the `anthropic` Python library, and three more import it, create a client and store the model name:

```python
%pip install anthropic

import anthropic

client = anthropic.Client()
MODEL_NAME = "claude-opus-5-5"
```

The `client` object is what later sends requests through `client.messages.create(...)`. The constant `MODEL_NAME` holds `"claude-opus-5-5"`, and each of the recipe's requests passes it as `model=MODEL_NAME`, so Tomasz writes the model name only once.